# Test plan: fixtures for a flagged-message parser

This plan covers a parser for the `compliance_review_item` object, which the Safety Cases API (beta, part of the Compliance API) returns when you read a flagged message listed in a Safety Case. The parser serves teams on three platforms, so the fixtures vary both the content and the sender.

**Content fixtures**

1. *Complete item.* `details` has `type` set to `message`, plus `message_id`, `model`, `content`, and `content_unavailable_reason`. Its `content` has type `create_message` and holds the stored `request` and `response`. Expect both to be saved.
2. *No stored response.* `details.content.response` is `null`, which happens when none was stored. Expect the request to be saved without an error.

**Sender fixtures**

| Platform | Sender | `actor` type | Field to extract |
| --- | --- | --- | --- |
| Claude Platform | Workspace key | `api_actor` | `api_key_id` |
| Claude Platform | Service account | `service_account_actor` | `service_account_id` |
| Claude Platform on AWS | AWS caller | `federated_actor` | `subject` |
| Claude Models on Google Cloud (Anthropic managed) | Google Cloud caller | `federated_actor` | `subject` and `provider.project_number` |

For both cloud rows, `subject` is the caller's identifier. In the Google Cloud row, `provider.project_number` is the number of the project.

**Forward-compatibility fixtures**

Anthropic can introduce new types for three fields, and the parser has to accept values that it has never seen. Write one fixture for each:

* an `actor` with an unfamiliar type
* a `read_reason` with a type other than `safeguards_review`
* an unfamiliar `content_unavailable_reason`

All three pass if the parser keeps the item and records the unknown value as received.